**How to scope a web-app testing agent on the Messages API**

These steps apply to Claude Models on Google Cloud (Anthropic managed), the Claude API that Anthropic runs and that you call through a Google Cloud project.

1. **Choose how the agent drives the interface.** The browser use tool and the computer use tool are offered with no beta label. The browser and computer use SDK toolsets are beta.
2. **Decide whether it needs memory or an advisor.** The memory tool is not marked beta, but the memory tool helpers are. The advisor tool is beta as well.
3. **Add code, file and web access.** The bash tool, text editor tool and code execution tool are available. For the web, you have the web search tool and the web fetch tool, each with dynamic filtering, plus web domain restrictions. Nothing in this step is beta.
4. **Define your own tools,** for example one that files a bug report. Custom tools (async tools included), strict tool use, forced tool use, parallel tool use, programmatic tool calling, the tool search tool and fine-grained tool streaming are all supported without a beta mark.
5. **Note the beta conveniences.** The tool runner, the tool runner compaction helper, the MCP connector and the client-side MCP helpers are beta.
6. **Match features to a model.** Steps 1 to 5 establish only that the offering has each feature. Open each feature's page and read its **Availability** section to see which models support it.
7. **Ask about gaps.** When a feature appears in neither the supported lists nor "Features not supported", your Anthropic account representative can tell you whether it is available.